# Zoom AI Companion API in the Zoom Plugin: Questions and Answers

These questions concern the Zoom plugin for Claude, kept under `partner-built/zoom-plugin` in Anthropic's `knowledge-work-plugins` GitHub repository. Its rest-api skill includes a reference file for the Zoom AI Companion API.

**I'm new to the Zoom plugin for Claude. Does it keep a list of the AI Companion endpoints somewhere, and where does that list come from?**

It does. The rest-api skill of the Zoom plugin contains a file at `skills/rest-api/references/ai-companion.md`, which describes itself as the "Authoritative endpoint inventory for AI Companion." The file mirrors the official Zoom API Hub OpenAPI document for the AI Companion product area. OpenAPI is a format for describing an HTTP API, and in that document the `paths` object lists the endpoints. The reference states that its HTTP methods and paths are generated from that official `paths` object. The plugin itself lives in the `partner-built/zoom-plugin` directory of the `knowledge-work-plugins` repository.

**Canonical URL for the AI Companion OpenAPI spec?**

The Zoom plugin's rest-api reference gives this OpenAPI JSON as the canonical source for the Zoom AI Companion API endpoints:

```
https://developers.zoom.us/api-hub/ai-companion/methods/endpoints.json
```

That JSON document belongs to the Zoom API Hub, and the plugin's `ai-companion.md` file is a mirror of it. The endpoint methods and paths listed in the plugin's reference are generated from the `paths` object of Zoom's document. So the markdown file is an inventory kept inside the plugin, while the JSON at that address is what the plugin names as the canonical origin of the endpoint list.

**I've been assuming AI Companion has its own hostname, something separate from api.zoom.us. Is that right?**

No. According to the Zoom plugin's reference for the Zoom AI Companion API, the base URL is `https://api.zoom.us/v2`. A base URL is the fixed prefix placed before each endpoint path, so the path of the AI Companion archive operation is appended to it like this:

```
GET https://api.zoom.us/v2/aic/users/{userId}/conversation_archive
```

The `/aic` segment belongs to the endpoint path and is not part of the base URL. For authentication details, the AI Companion reference links to a separate file named `authentication.md` in the rest-api skill's references folder.

**A coworker told me the whole AI Companion API boils down to one call. That sounds too small. Is she correct?**

She is, going by the Zoom plugin's rest-api reference. Its coverage table for the Zoom AI Companion API counts 1 endpoint operation, 1 path template and 1 tag. A path template is an endpoint path with placeholders such as `{userId}`, and a tag is the label that groups related operations. The only tag is named Archive, and the tag index lists one operation under it. Since the reference is generated from Zoom's official API Hub OpenAPI document, those counts reflect what that document held for this product area when the file was generated.

**So I'm poking around trying to pull a user's AI Companion conversation history. What request would I actually make?**

The Zoom plugin's reference lists one endpoint for the Zoom AI Companion API:

```
GET /aic/users/{userId}/conversation_archive
```

Its summary reads "Get AI Companion conversation archives", its operation ID is `GetAICconversationarchives`, and it is grouped under the Archive tag. An operation ID is the name the OpenAPI document gives to an operation. The method is GET, and `{userId}` is a placeholder in the path template for the user in question. The path goes after the base URL `https://api.zoom.us/v2`. Before implementing the call, look up the exact scopes on the Zoom API Hub operation page, as the reference advises.

**Experienced with Zoom OAuth here. I figure one broad product-level scope name covers AI Companion and I can guess it. Safe?**

The Zoom plugin's AI Companion API reference advises against relying on a guess. It notes that scope names, the permissions an app needs in order to call an endpoint, are defined per operation and frequently use granular scope names. Its instruction is: "Check the API Hub operation page for the exact scopes before implementation." For the Zoom AI Companion API, that means opening the Zoom API Hub page for `GetAICconversationarchives`, since the plugin's endpoint table lists only the method, path, summary and operation ID and gives no scope names.

**The rest-api skill has an examples folder too. My understanding is that I should take path names from the reference file and treat the examples as patterns only. Correct?**

Yes, that matches how the Zoom plugin's AI Companion API reference divides the work. The `ai-companion.md` file is meant for endpoint discovery and inventory: finding out which Zoom AI Companion operations exist, along with their methods and paths. The `../examples/` folder in the rest-api skill is meant for orchestration patterns, and the reference says it is not the canonical source of path names. When you need the exact spelling of a path such as `/aic/users/{userId}/conversation_archive`, take it from the reference file, which mirrors the official Zoom API Hub OpenAPI document.